Where does the identical part of the prompt end? Answering that question tells a developer where to mark a Claude API request for prompt caching. Take a translation service that sends a fixed style guide and glossary with each new passage. The guide and glossary go first, the passage goes after them, and `cache_control` goes on the glossary block rather than on the passage. That marked position, the last block unchanged from request to request, is the cache breakpoint.